**Subtracting a user message's timestamp from the reply's: what does the gap cover?**

*Curious. In a Compliance API export the user turn says `2026-04-10T08:09:10Z` and the assistant turn says `2026-04-10T08:09:11Z`. Is that one second the wait before Claude started?*

It runs to the end of the reply, not the start. In the Get chat messages response (Claude Enterprise), `created_at` means different things by `role`. On a user message it records when the message was sent. On an assistant message it records when Claude finished generating the message. In your pair, the user sent the message at 08:09:10 and generation was complete at 08:09:11, so the difference spans from sending to a finished answer.